**Hookify has a "Verified" label in the Claude marketplace. I take that to mean Anthropic checked who the developer is. Have I got that right?**

Yes, that is what the label means. Verified is a developer tier in the Claude marketplace, and the marketplace explains it in one sentence: "Verified plugins come from developers whose identity Anthropic has verified." The statement is about the identity of the developer behind a plugin. Hookify carries this tier on its listing, where it also appears under the Claude settings category. The plugin itself lets users create custom behavioral guardrails for Claude through simple markdown files, with rules that warn about or block unwanted behaviors.